**Q: So most of the final initiating-coverage report is reused from earlier tasks rather than written fresh?**

That's right. The content reuse strategy in the skill's Task 5 (Report Assembly) reference, in the equity-research plugin of Anthropic's anthropics/financial-services repository, splits the report three ways:

- Task 1 company research, 40-50%: converted to Word with charts added
- Task 2 and 3 model and valuation data, 30-40%: extracted tables plus written interpretation
- Original writing, 10-20%: investment thesis, projection assumptions, scenario analysis

The stated reasons are to avoid rewriting 6-8K words that are already good, to maintain quality, to focus effort on quantitative interpretation and the investment thesis, and to use the actual files programmatically.